**WeInc calls its Domain for Anything plugin "safe by design". What is that claim based on?**

WeInc gives two grounds in its Claude marketplace listing. The first concerns destinations: the Domain for Anything plugin, which points a domain you own at a page of your choice from a chat with Claude, refuses shortened links, downloads, non-https addresses and fake sign-in pages. The second concerns money: nothing is bought in the chat. You can ask Claude whether a domain is free, for example, but no purchase takes place in that conversation. The phrase "safe by design" is WeInc's own description of these limits.